A head teacher in a country the phone-based math tutor hasn't reached asks whether it might arrive, and whether pupils could ever use it together instead of one by one. The tutor is Rori, built by Rising Academies with Claude. At the time of Anthropic's case study, Rising Academies was expanding Rori to more countries and developing open-ended lessons beyond its core curriculum. Group use was still an idea for the future: Product Manager Owen Henkel said his vision included group chats where "Rori is one member in a conversation with multiple students." The case study presents those group chats as Henkel's vision rather than as an available feature.